Most turns in a wedding-planning chat start quickly, but now and then a late turn takes longer than it did before the team switched to sending only new messages to the Claude API. No exception is thrown and no handler fires.

This matches a silent failure of a message thread. A thread lets each call after a conversation's first, called a continue, upload just its new messages. When a continue can't go on, the whole conversation is sent again, and that path is slower than having no thread at all. An SDK helper may perform the resend, or drop the thread, with no error reaching the application code, so clean logs prove nothing.

The evidence is in request sizes: count the large requests after a conversation's first. Then look at things that work against threads, such as long gaps between calls or a client retry that sends one call twice.